**Letting one MCP tool work on a record made by another**

For an `add_photo` tool to reach the print order that a `start_order` tool began, both tools on the MCP (Model Context Protocol) server need an edit. The creating tool has to produce a unique ID, store the new record under it and send the ID back to Claude. Any tool that later reads or modifies the record has to gain an input for that ID and look the record up with it. Those two edits, one on the creating side and one on the using side, give the server what the MCP specification calls a handle.